`workflow_run.created` and `workflow_run.status_ended` are the two Claude Managed Agents (beta) session events that bound a dynamic workflow run. A client keeps a set of open run IDs, adding `event.workflow_run_id` on the first event and removing it on the second. A third event, `workflow_run.error`, does not end a run, so the ID stays in the set when it arrives. In Python, inside the loop over the session's event stream:

```python
match event.type:
    case "workflow_run.created":
        open_runs.add(event.workflow_run_id)
    case "workflow_run.status_ended":
        open_runs.discard(event.workflow_run_id)
```

Declare `open_runs: set[str] = set()` before the loop.